One kind of credential stays untouched when a Claude account is signed out on all devices. Browser, mobile and desktop sessions end, and so do Claude Code sign-ins, including tokens created with `setup-token` for continuous integration. The exception is API keys: using the "Log Out" button in Settings > Account at claude.ai to end all active sessions has no effect on them.